A freelance web designer has finished the layout for a client's site, but the forms are still placeholder boxes with a button that says "Submit." She wants help with both halves of the job: how the forms are built and what words go on them. In the Claude plugin marketplace she can find Form Design & Copy, a plugin by Automations.app. According to its listing, it bundles 12 skills for two connected tasks, designing website forms and writing conversion-focused form copy, meaning wording intended to get visitors to complete the form. That pairing fits her problem because she would otherwise handle the structure and the text separately. The plugin appears on the marketplace page as "Form Design & Copy - Automations.app," at claude.com/marketplace/plugins/form-design-copy-automations-app.